**`action` values on an `organization` resource**

On an RBAC (role-based access control) role permission whose `resource.type` is `organization`, the `action` field takes one of three kinds of value. It can be a product-feature entitlement, such as `chat`. It can be an admin-panel permission entitlement, whose name follows the pattern `permission_*`. Or it can be a blanket capability-access mode, either `capability_access_all` or `capability_access_all_ga`, which covers a set of product-feature entitlements in one row. These values come from the Claude API's List RBAC Role Permissions endpoint, which is available to Claude Enterprise organizations only.